Anthropic's deletion of Sealed Safety Data from an Amazon S3 bucket on Claude Platform takes the whole object as its unit. Under Enterprise Frontier Safeguards (EFS, beta), the condition for deleting an object is that everything in it is past the retention period, a span of up to 28 days after the request is sent. Old versions and some objects stay longer. Sealed Safety Data is the encrypted form, in Anthropic's format, of prompts, responses, and model reasoning.